**Why is Anthropic's program for engineers called a "residency"? It sounds like something from a hospital.**

The resemblance reflects how the program is designed: the Frontier Deployed Engineer Residency, the first program in Claude Frontier Academy, follows the medical model for building expertise. Anthropic draws the parallel in three parts. Doctors learn from practicing physicians, and engineers in the Residency learn from practitioners. Doctors train on real cases, and residents practice on realistic ones. Doctors are assessed before they practice alone, and residents are assessed on their work before they earn the credential. In practice, residents build a Claude system for a simulated enterprise, lead a deployment at their own organization, and face graded assessments.